During code review, Sophie Campbell notices that a contractor's Zoom Cobrowse prototype creates its access token in browser JavaScript, with the signing credential bundled into the page. She wants to know how the credentials should be split.

The Zoom plugin's Cobrowse runbook, published in the anthropics/knowledge-work-plugins repository, covers this under its step on JWT claims. A JWT here is the signed token that the customer or agent obtains before starting or joining a session. The runbook's rules are:

- Sign the JWT on the backend only.
- Use the SDK Key for the SDK token context.
- Keep the SDK Secret server-side.

The prototype breaks the first and third rules. Sophie can ask the contractor to move token signing to the backend, so that the SDK Secret stays on the server and out of the browser bundle.